`Linear refused to refresh the token for org …` is a log message of the Linear × Claude Managed Agents bridge (`anthropics/claude-quickstarts`). It means that Linear answered `invalid_grant`, because the workspace uninstalled the app, and the fix is to reinstall at `/oauth/authorize`. An `invalid_client` in the log points elsewhere: `LINEAR_CLIENT_SECRET` is wrong. A separate message, "Linear rejected the install", can appear after approving. The server log then has Linear's response, and the usual cause is `BASE_URL` not matching the app's callback URL.